DXA is the unit in which the `docx` JavaScript library takes table widths. One DXA is a twentieth of a point, and 1440 DXA equals 1 inch. On a Letter-size page with 1-inch margins, the usable width is 9360 DXA. The `docx-js.md` tutorial in the resume-generator demo of anthropics/claude-agent-sdk-demos gives these figures and marks the unit on a cell with `WidthType.DXA`:

```javascript
width: { size: 4680, type: WidthType.DXA }
```